**New to this. After updating my Google project's data controls, what's inside the encryption key part of the reply?**

The part you mean is `cmek`, the customer-managed encryption key control. In the example response from the Claude API's beta Update Google-Managed Project Data Controls endpoint, it has a `type` of `"disabled"` and an array named `retired_keys`:

```json
"cmek": {
  "retired_keys": [
    {
      "expires_at": "2019-12-27T18:11:19.117Z",
      "external_key_id": "ekey_01SDCCSbTxrXDpWc1phhtcfK",
      "region": "us"
    }
  ],
  "type": "disabled"
}
```

Each entry in `retired_keys` carries three fields: `expires_at`, a timestamp; `external_key_id`, an External Key ID starting with `ekey_`; and `region`, a region code such as `"us"`.